# Troubleshooting: Claude can't use an MCP server's tools

**Applies to:** Claude Code sessions and Agent SDK applications with MCP (Model Context Protocol) servers.

**Symptom:** Claude tries a server's tools and gets error text back. Two messages lead to different repairs, so read the wording first.

**The message starts with `No such tool available`.** Look for a sentence after the tool name. Claude Code adds one whenever it can tell why the tool is absent, giving either the reason or the tool to call instead. A mismatch in letter case, for instance, reads like this:

```text
Error: No such tool available: read. Tool names are case-sensitive: call Read instead.
```

If the same server's tools keep producing the error, inspect the server's status from either place:

```text
/mcp              (inside the session)
claude mcp list   (in your shell)
```

Reconnect a failed server from `/mcp`.

**The message says the server is disabled.** The full text is `MCP server "<name>" is disabled — re-enable it via /mcp to use its tools`. Here the server is turned off, Claude Code made no connection, and the tool didn't run. A server that you disabled deliberately can stay as it is. When Claude needs its tools, enable it in the way that matches your setup:

* At the Claude Code prompt, use `/mcp`.
* In a TypeScript Agent SDK application, call `toggleMcpServer()` and set `enabled` to `true`.
* In a Python Agent SDK application, call `toggle_mcp_server()` and set `enabled` to `True`.